**Sending independent FHIR operations together**

When several FHIR operations do not depend on one another, for example reading two patients and creating an Observation, a failure in one need not stop the rest. What suits this case is separate handling of each entry, tolerance for partial success, and a per-entry status in the reply. According to the `fhir-developer` skill in Anthropic's Claude for Healthcare plugin, those are the properties of the Bundle with `"type": "batch"`, the batch Bundle.